**Decision guide: interpreting values from `anthropic_rbac_group`**

The Anthropic Terraform provider (`anthropics/anthropic`, in public beta) includes a data source, `anthropic_rbac_group`, that reads an RBAC (role-based access control) Group. Each case below pairs a situation with what the returned values mean.

**You need to refer to one specific group.** Use `id`, the String that holds the ID of the RBAC Group. The `name` String is the group's name, but it is "Not uniqueness-enforced", so more than one group can carry the same name.

**`role_ids` came back as `null`.** Treat the answer as unknown. The provider uses `null` here to signal that role data was temporarily unavailable, and a retry is the way to distinguish that condition from an empty list.

**`role_ids` lacks a role that the group should have.** Go to the admin settings, because that is where role attachment is managed. The attribute is a List of String reporting the RBAC Role IDs attached to the group, and this API offers role attachment as read-only.

**`source_type` is `"scim"`.** The group was provisioned by the identity provider.

**`source_type` is `"direct"`.** The group was created directly. One example is a group made in the organization's admin settings.

No third value is listed for `source_type`. It is a String that tells how the RBAC Group was created, and `"direct"` and `"scim"` are its available values.